**Q: Management just changed guidance mid-quarter. I believe the Earnings Reviewer plugin in Claude can roll that into a model even without a fresh earnings print. True?**

True. The model-update skill in the Earnings Reviewer plugin updates financial models with new data, and its Claude marketplace listing names four kinds: quarterly earnings, management guidance, macro changes and revised assumptions. Guidance appears there as an input in its own right, alongside quarterly results. Given the new data, model-update does three things: it adjusts estimates, recalculates valuation and flags material changes. The same skill applies when the trigger is a macro change or one of your own revised assumptions.